Orders, labels, tracking, returns, service points and checkout make up the delivery journey that a merchant can handle by asking Claude in a chat, according to a shipping platform's entry in the Claude marketplace. The merchant first links an account, and access then follows the permissions already set for the user on that platform. The entry making this claim is the one for the Sendcloud plugin.